Draup for Sales, a Claude marketplace plugin for B2B sellers, includes industry-level tools whose names start with `ecosystem_`. Many of the names contain the word vertical, meaning an industry sector. The plugin's listing names the following eight among the tools that share this prefix:

```
ecosystem_get_vertical_it_spend
ecosystem_get_vertical_key_priorities
ecosystem_get_vertical_outsourcing_vendors
ecosystem_get_vertical_outsourcing_customers
ecosystem_get_vertical_organization_top_employers
ecosystem_get_vertical_organization_top_startups
ecosystem_get_organization_increasing_workforce
ecosystem_get_organization_decreasing_workforce
```